**`OTEL_EXPORTER_OTLP_LOGS_ENDPOINT` for SIEM export in Claude Code**

`OTEL_EXPORTER_OTLP_LOGS_ENDPOINT` is the environment variable that directs Claude Code's OpenTelemetry events to a SIEM. It can point at the SIEM's own OTLP receiver, or at an OpenTelemetry Collector that forwards to the SIEM's native ingest API.

```bash
export OTEL_EXPORTER_OTLP_LOGS_ENDPOINT=https://siem.example.com:4318/v1/logs
```

Sessions that export to the Enterprise Admin Console's collector are an exception. For those, skip this setup and forward events to the SIEM from that collector.